**Briefing: the Claude Agent SDK**

**What it is.** The Claude Agent SDK is a collection of tools that helps developers build agents on top of Claude Code, Anthropic's agentic coding solution. Anthropic says that, at its core, the SDK supplies the primitives to build agents for whatever workflow a developer is trying to automate.

**The name.** It was previously called the Claude Code SDK. Anthropic announced the rename on September 29, 2025, in "Building agents with the Claude Agent SDK," explaining that the agent harness behind Claude Code can power many other kinds of agents as well.

**What can be built.** That article gives four examples:

- Finance agents understand a portfolio and goals and help evaluate investments by accessing external APIs, storing data and running code for calculations.
- Personal assistant agents book travel, manage a calendar, schedule appointments and put together briefs by connecting to internal data sources and tracking context across applications.
- Customer support agents handle high-ambiguity requests such as service tickets by collecting and reviewing user data, connecting to external APIs, messaging users back and escalating to humans when needed.
- Deep research agents search file systems, synthesize information from multiple sources, cross-reference data across files and generate detailed reports.

**How to think about design.** According to Anthropic, Claude in Claude Code often operates in a specific feedback loop: gather context -> take action -> verify work -> repeat. Anthropic offers this loop as a useful way to reason about other agents and the capabilities they should be given, and the article walks through it using an example email agent.